# Zoom WebSockets and RTMS Compared

Two Zoom technologies are easy to mix up, and the `setup-zoom-websockets` skill warns against confusing them. The skill belongs to the partner-built Zoom plugin for Claude in the anthropics/knowledge-work-plugins repository on GitHub. The first technology is Zoom WebSockets, a persistent connection over which Zoom sends notifications. The second is RTMS, which stands for Realtime Media Streams.

| Feature | WebSockets | RTMS |
|---|---|---|
| Purpose | Event notifications | Media streams |
| Data | Meeting events, user events | Audio, video, transcripts |
| Use case | React to Zoom events | AI/ML, live transcription |
| Plugin skill | `setup-zoom-websockets` | `rtms` |

The dividing line is what travels over the connection. A WebSocket reports that something happened, for example `meeting.ended` or `user.created`. RTMS carries the meeting's audio, video and transcripts.

**When the data is media.** An app that needs real-time audio, video or transcript data is on the RTMS side of the table. For that case, `setup-zoom-websockets` says to use the plugin's `rtms` skill instead. A live transcription tool is one example.

**When the data is events.** An app that responds when a meeting starts or a participant joins stays with WebSockets. For sample code, the skill points to the GitHub repository `just-zoomit/zoom-websockets`, a Node.js WebSocket sample that authenticates with Server-to-Server (S2S) OAuth. That is the app type the skill lists as a prerequisite for Zoom WebSockets, together with the app's Account ID, Client ID and Client Secret.